**System properties in the Anthropic Java SDK**

`anthropic.apiKey`, `anthropic.authToken` and `anthropic.baseUrl` are Java system properties that configure the Anthropic Java SDK client for the Claude API. Each one takes precedence over its own matching environment variable: `anthropic.apiKey` over `ANTHROPIC_API_KEY`, `anthropic.authToken` over `ANTHROPIC_AUTH_TOKEN`, and `anthropic.baseUrl` over `ANTHROPIC_BASE_URL`. When both members of a pair are set, a client created with `AnthropicOkHttpClient.fromEnv()` uses the value of the system property.